**Q: I fixed the bug a subagent flagged, reran the Claude orchestration-mode example, and got the identical finding back. Is something stale?**

Probably the journal. The Claude API orchestration-mode example (Python SDK) records each subagent's result in a local JSON file, keyed by the SHA-256 of its prompt. The key covers the prompt text only, so the exact same prompt keeps returning the recorded result even though your code changed. A line such as `[journal] cache hit for` followed by the first 12 characters of the key on stderr confirms it. Delete the journal file to start fresh.

Keep the journal's scope in mind as well: it deduplicates across runs, not within a single fan-out wave, so it does not collapse identical subtasks queued in the same batch.